`new MyBrowser(backend, { ... })` constructs your driver class for the beta browser toolset in Anthropic's TypeScript SDK. If the class implements the gated members `javascript_exec` and `file_upload`, this call enables them:

```typescript
const browser = new MyBrowser(backend, {
  configs: { javascript_exec: { enabled: true }, file_upload: { enabled: true } },
  confirm: makeConfirm(),
  urlPolicy
});
```

Here `makeConfirm()` is your factory for the approval callable that both members require, and `urlPolicy` is your check on `navigate` URLs. Add a `filePolicy` for `file_upload`. Keep `javascript_exec` off unless egress rules restrict outbound connections to the hosts the task needs.